Nadia is prototyping a meal-planning assistant in C#. She has two home-made parts that she dislikes: a text file of user preferences that she pastes into every prompt, and a separate "second opinion" call that she stitches in by hand. She wonders whether the Anthropic library offers tools aimed at these jobs.

The Anthropic C# SDK added two candidates in spring 2026, both as betas. The advisor tool arrived in version 12.14.0, released on 2026-04-09. The memory tool arrived in version 12.18.0, released on 2026-05-05. The memory tool is the one to evaluate against her preferences file, and the advisor tool is the one to evaluate against her second-opinion call. A project on 12.14.0 through 12.17.0 has the advisor tool only, so Nadia upgrades to 12.18.0 or later to try both.